`budgetTokens(N)`, called on `ThinkingConfigEnabled.builder()` in the Claude API Java SDK, sets a fixed token budget for thinking. Its status falls into three tiers by model:

- **Supported:** models older than 4.6, which enable thinking this way.
- **Deprecated:** Claude Opus 4.6 and Claude Sonnet 4.6.
- **Removed:** Fable / Mythos 5/5.1/5.2, Opus 4.7+ and Sonnet 5+, which return a 400.

```java
.thinking(ThinkingConfigEnabled.builder().budgetTokens(N).build())
```

Models in the second and third tiers should use adaptive thinking (`ThinkingConfigAdaptive`), in which Claude decides how much to think.